# Code review: a shared Claude Code settings file

A developer proposes committing this `.claude/settings.json`, the shared project file that teammates receive through git. The organization's managed settings (the ones an administrator deploys) set all four keys to `true`.

```json
{
  "remoteControlAtStartup": false,
  "useAutoModeDuringPlan": false,
  "syncClaudeAiSkills": false,
  "syncClaudeAiPlugins": false
}
```

**`remoteControlAtStartup`: keep it.** Claude Code honors `false` from `.claude/settings.json` or `.claude/settings.local.json` even over a managed `true`, while a project or local `true` is ignored. A server-managed `true` is a separate case, handled under enabling Remote Control for all sessions.

**The other three: remove them.** Claude Code ignores a `false` for these keys in the shared file. Over the winning managed source's `true`, it honors `false` from any managed source, `--settings`, `~/.claude/settings.json` or `.claude/settings.local.json`. For `useAutoModeDuringPlan`, there are cases where a user or local `false` doesn't apply, so read that key's entry.

**Before adding more keys.** Look up each key's scope in the settings index. A scope other than `Any file` can mean that Claude Code ignores the key in a repository file, although such a file can still switch off a few of those keys, as each entry's Scope line says. Telemetry export variables inside `env` never apply from the shared file, apart from a few off values.

**Expect a trust step.** If later commits add `permissions.allow` rules, `permissions.additionalDirectories`, `extraKnownMarketplaces` or `env` values, the first three and most `env` values take effect only once each teammate trusts the folder. A teammate who hasn't done so still sees prompts and gets no plugins from a declared marketplace. `deny` and `ask` rules need no trust and apply right away.